A developer writing a proxy for an Apple-platform app may need to know what kind of requests will arrive from the Swift side. With `.proxied` authentication in Claude for Foundation Models (beta), where the app routes calls through its own back end, the proxy receives standard Messages API requests. The Messages API is the API underlying this package for Apple's Foundation Models framework, and the place to read about it is the Claude API reference.